"Build your AI software factory" is how one Claude Marketplace listing opens its pitch, and the sentence goes on to claim that the world's most demanding engineering organizations trust the platform in question. The product being described is Grok Build, an AI coding platform labeled "Powered by Claude" and designed for teams and agents to build software together.